`anthropic-workspace-id`, the Claude API header that holds a workspace ID of the form `wrkspc_...`, is refused on Admin API requests. Elsewhere it is required for an API key scoped to the whole organization, but that requirement stops at the Admin API. A raw HTTP request to the Admin API therefore omits the header, whatever the scope of the key. In cURL, this is the argument to leave out of those calls:

```bash
-H "anthropic-workspace-id: wrkspc_..."
```